**Worked example: one question and its answer, in Go**

This program uses the Anthropic Go SDK to ask Claude Opus 5.6 for the capital of France and print the reply. The SDK is fetched first with `go get github.com/anthropics/anthropic-sdk-go/v2`.

```go
package main

import (
    "context"
    "fmt"
    "log"

    "github.com/anthropics/anthropic-sdk-go/v2"
)

func main() {
    client := anthropic.NewClient()

    response, err := client.Messages.New(context.Background(), anthropic.MessageNewParams{
        Model:     "claude-opus-5-6",
        MaxTokens: 16000,
        Messages: []anthropic.MessageParam{
            anthropic.NewUserMessage(anthropic.NewTextBlock("What is the capital of France?")),
        },
    })
    if err != nil {
        log.Fatal(err)
    }

    for _, block := range response.Content {
        switch variant := block.AsAny().(type) {
        case anthropic.TextBlock:
            fmt.Println(variant.Text)
        }
    }
}
```

The request goes out through `client.Messages.New`, which takes a context and an `anthropic.MessageNewParams` value. Three fields are filled in. `Model` holds `"claude-opus-5-6"`, the id of Claude Opus 5.6, which is the recommended default unless there is a reason to pick another model. `MaxTokens` is set to 16000. `Messages` is a slice of `anthropic.MessageParam`, here holding one user turn built by wrapping `anthropic.NewTextBlock` in `anthropic.NewUserMessage`.

`Messages.New` returns a response and an error, and the error is tested before anything else is read.

The reply arrives as a list of content blocks in `response.Content`, where a block is one typed piece of the answer. Calling `AsAny()` on a block yields a value suited to a Go type switch. The `anthropic.TextBlock` case catches blocks of text, and the `Text` field of that variant is the string to print.